The workspace without Enterprise Frontier Safeguards (EFS) is where a platform on Claude Platform sends a customer's requests when it moves them off EFS. This workspace doesn't use the customer's own bucket or key. Its own settings for storage, retention, and Anthropic Human Review apply instead. When the customer has a customer-held bucket, the bucket and any key remain attached to the customer's linked workspace.